Primary care visits, ambulatory follow-ups and minor injury visits are the outpatient encounters that one diagnosis coding skill in the Claude for Healthcare plugin was built for and validated on. Coders dealing with inpatient-specific conventions (POA indicators, DRG considerations) or with specialty regimes heavy in 7th-character logic (poisonings/adverse effects, obstetrics) will find those not specifically covered. These are the scope limits stated for the ICD-10-CM Coding Skill.